**What's the right unit for tracking thinking cost in a tool agent: per request or per question?**

Track it per question, which is one turn. A turn on the Claude API can span several requests, because each round of tool calls needs another one. Sum the usage over all of them, and zero the counters whenever a new question starts. In this Python SDK code, `send()` wraps `client.messages.create`:

```python
output = thinking = 0  # reset for each new question
while True:
    response = send()
    output += response.usage.output_tokens
    if details := response.usage.output_tokens_details:
        thinking += details.thinking_tokens
    messages.append({"role": "assistant", "content": response.content})
    if response.stop_reason != "tool_use":
        break
    ...  # run the tools, append the results
```

The `if` reads `thinking_tokens` only when `output_tokens_details` is present.